A franchise support specialist at a café chain is helping a store owner who wants a seasonal flyer. He needs to look over the available images and layouts in the chain's Frontify library, then get a finished file out, and he would like to do it while working in Claude.

The Frontify plugin's listing in the Claude marketplace includes seven tools for displaying, retrieving and exporting content. Two are for display: `frontify_display_assets` and `frontify_display_templates`. Two retrieve information: `frontify_get_assets_data` and `frontify_get_brand`. One, `frontify_generate_url`, is named for generating a URL. The remaining two concern exports: `frontify_export_creative` and `frontify_cancel_creative_exports`.

Judging by the names, the display tools match his first step of viewing images and templates, and `frontify_export_creative` matches getting the flyer out. Should he start an export he no longer wants, `frontify_cancel_creative_exports` is the listed tool for canceling.